**Call-count fields: null rules and date-range totals**

`read_call_count`, `write_call_count` and `unclassified_call_count` in the Claude API's Get Connector Usage response are null, never 0, when the read/write split is not enabled for the organization or when the day is before 2026-05-29. A date-range total is the sum of the per-day values, except that a window extending before 2026-05-29 is null instead of a sum of its covered days. Rollup mode (`starting_date`/`ending_date`) applies both rules server-side. The endpoint is `GET /v1/organizations/analytics/connectors`, for Claude Enterprise organizations using a key with the `read:analytics` scope.